**Why does my `schema_enforcement_failed` branch never run on Claude Haiku 5.5?**

*I added a handler for the `schema_enforcement_failed` stop reason to our structured outputs code. It has never fired on Claude Haiku 5.5, so I've been treating that as proof that every response matches the schema.*

The handler can't fire on that model. Claude Mythos Preview and all models numbered 5.5 or lower, Claude Haiku 5.5 included, don't return `schema_enforcement_failed` for structured outputs on the Claude API.

Its absence therefore proves nothing about the content. On these models, a string `enum` value can come back with different capitalization than your schema lists, and the response still finishes normally, without an error or a special `stop_reason`.